**Refusal fallback middleware: `null`, not `"standard"`**

The Claude SDK's refusal fallback middleware performs client-side fallback, resending a refused request to the models listed in its entries. Every entry should carry `speed` set to `null`. That value strips `speed` from the retry, so a request first sent in fast mode is retried at standard speed. Do not use `"standard"` for this purpose in client-side entries. A Python entry looks like this:

```python
{"model": "claude-opus-4-8", "speed": None}
```